**Q: A reviewer left comments on my pull request, and I'd love to get back to the Claude Code chat that goes with it. Is there a way to look conversations up by PR?**

Use the `--from-pr` flag with the pull request's number:

```bash
claude --from-pr <number>
```

In the Claude Code CLI, this opens the session picker filtered to sessions linked to that pull request. A session is a saved conversation tied to a project directory, and the picker is where you select one to resume. The command narrows the picker to linked sessions and leaves the selection to you. Plain `claude --resume` opens the picker without the pull request filter.